**What `"precomputeCompactionEnabled": false` changes**

Setting `precomputeCompactionEnabled` to `false` stops Claude Code from preparing conversation summaries in the background; it writes the summary when the conversation compacts. In a terminal session you can also switch off the **Precompute compaction** row in `/config`, if that row appears. The `false` value has a second effect: idle compaction, which summarizes a long conversation you've stepped away from, turns off too in the VS Code extension's chat panel and the desktop app.

```json
{
  "precomputeCompactionEnabled": false
}
```